# Questions and answers about Claude Code 2.1.186

Version 2.1.186 of Claude Code, Anthropic's agentic coding tool for the terminal, changed skills, retries, code review and sign-in options.

**What happens when a `SKILL.md` file has malformed YAML frontmatter?**
Claude Code loads the skill body with empty metadata. Before this release, the skill failed silently.

**Which naming styles do skill frontmatter keys accept?**
Kebab-case, snake_case and camelCase all work for `display-name`, `default-enabled`, `fallback` and the `metadata.*` keys.

**How high could `CLAUDE_CODE_MAX_RETRIES` go in this release?**
It was capped at 15. For unattended sessions, the changelog recommended `CLAUDE_CODE_RETRY_WATCHDOG` instead. A later release, 2.1.199, made `CLAUDE_CODE_RETRY_WATCHDOG` lift the cap of 15.

**Why does `/login` show "Claude Platform on AWS - refresh credentials" on some setups?**
The option was added in 2.1.186, and it appears when `awsAuthRefresh` is configured.

**What does a warning about the `it2` CLI relate to?**
It came with the new `teammateMode: "iterm2"` setting. The warning appears when auto mode cannot find the `it2` CLI.

**Which engine does `/review <pr>` use?**
As of this release, it uses the same review engine as `/code-review medium`.

**Are permission requests from background subagents still denied automatically?**
No. They surface in the main session, where the dialog shows which agent is asking and Esc denies just that tool.